A retry loop that looks only at status codes can resend project deletions that should have stopped. For projects in claude.ai's new projects experience, a 5xx or 429 from the Compliance API's Delete project endpoint is eligible for another attempt only when one particular response header is absent. Claude Enterprise organizations, the only ones with access to the endpoint, should have their client read the headers first and end the loop on `x-should-retry: false`.